**Extending keyboard review to the eight click tools (TypeScript)**

Prompting for mouse actions as well as typing takes one change to a `confirm` callable in the Claude TypeScript SDK's beta computer toolset: merge the click tool names into the set that triggers your own `askUser()`. Unlisted tools pass automatically, and so will tools added in future. That set is `ASK_FIRST`. Use `new Set(KEYBOARD)` for keyboard-only review; Python writes the merged form as `KEYBOARD | CLICKS`.

```typescript
import type { BetaComputerConfirmContext } from "@anthropic-ai/sdk/helpers/beta/toolsets";

const KEYBOARD = ["type", "key", "hold_key"];
const CLICKS = [
  "left_click", "right_click", "middle_click", "double_click",
  "triple_click", "left_click_drag", "left_mouse_down", "left_mouse_up"
];
const ASK_FIRST = new Set([...KEYBOARD, ...CLICKS]);

async function confirm(ctx: BetaComputerConfirmContext): Promise<boolean> {
  if (!ASK_FIRST.has(ctx.member)) {
    return true;
  }
  return askUser(`Allow the "${ctx.member}" tool?`);
}
```